The meeting screen in Ravi's sales-training app appears on the phone as expected, yet the user never gets into the meeting. Because the interface looks fine, he is unsure where the fault could be.

This symptom has its own branch in the fast decision tree of the Meeting SDK React Native preflight runbook, which ships in the Zoom plugin for Claude. When the UI loads but cannot join, the runbook points to a wrong role, ZAK or password field, or to invalid meeting data. A ZAK is the credential that the runbook lists for host start flows when needed.

Ravi therefore inspects the values sent with the join. He confirms that the role is right for this user, that the ZAK and password fields are correct, and that meeting data such as `meetingNumber` is valid.